Categorizing and matching transactions, and reconciling accounts, are bookkeeping jobs that a QuickBooks Online user can carry out in Claude. The claim comes from a Claude marketplace listing, which words it as "Categorize and match transactions, reconcile accounts". The plugin described there is Intuit QuickBooks, listed at claude.com/marketplace/plugins/quickbooks-labs.